**Picking the async variant for web or desktop control in Python**

Async Python code that connects Claude to a browser or a desktop has a dedicated SDK class for each target. You still supply the browser or desktop and the driver that operates it, and the feature is in beta. For webpages, the class to reach for is `BetaAsyncAbstractBrowserToolset20260801`. For a desktop with mouse and keyboard, it is `BetaAsyncAbstractComputerToolset20260801`. Both names end in the suffix `20260801`.